`configs` on a beta browser toolset driver maps member names (browser operations) to settings containing `enabled`. Below, `MyBrowser` is a driver class that implements `read_console`; the code enables that member and disables `navigate`. The Anthropic Python SDK takes `configs` as a keyword argument:

```python
browser = MyBrowser(
    backend, configs={"read_console": {"enabled": True}, "navigate": {"enabled": False}}
)
```

The TypeScript SDK takes it inside an options object:

```typescript
const browser = new MyBrowser(backend, {
  configs: { read_console: { enabled: true }, navigate: { enabled: false } }
});
```